Keeping law clinic students learning how to research is one stated reason that Anthropic's legal-clinic plugin hands them unverified leads and withholds finished research. The plugin presents this as a teaching safeguard as well as an ethical one: "Students still learn to research. They just start from a better place." The idea is summed up as "Roadmap, Not Research", the phrase that heads the plugin's `research-start` skill.